**I switched the `ant` CLI back to my default profile after some Claude Admin API work. That wipes the admin credential, doesn't it?**

No. Switching changes which profile is active, but the profile you used for the admin sign-in still has its credential stored on disk. To get rid of it, log out of that profile by name. For a profile called `admin`:

```bash
ant auth logout --profile admin
```

This command does two things: it revokes that profile's tokens on the server, and it deletes the stored credential. Run it when you won't need the credential for your next admin session. If you named the profile something else at sign-in, pass that name in place of `admin`.